The clinical-trial-forecast skill, published in Anthropic's anthropics/life-sciences GitHub repository, estimates the probability that a registered clinical trial meets its goal. While it runs, its agents write code and execute that code on the user's own computer, inside the Claude Science sandbox. Two things limit what the code can do: the sandbox itself and the folders the user grants. For that reason the skill's README advises granting only the run folder, the directory made for a single trial that holds the uploaded files and the outputs.